# The Zoom plugin's catalog of Video SDK build errors on Linux

Anthropic's knowledge-work-plugins repository on GitHub holds a partner-built Zoom plugin, a Claude plugin for planning, building and debugging Zoom integrations. Among its material for the Zoom Video SDK on Linux is a troubleshooting page titled "Common Build Errors". The page sorts failures into five groups: CMake errors, linker errors, header include errors, runtime errors and compiler errors. Each entry pairs an error with its fix, and a few entries also name a cause.

CMake is the tool that configures the build. When it reports "Could not find glib-2.0", the page's remedy is to install the GLib development package:

```bash
sudo apt install -y libglib2.0-dev
```

The linker joins compiled code to libraries. The message ``undefined reference to `CreateZoomVideoSDKObj'`` appears because `libvideosdk.so` is not being linked, and two CMake lines correct it:

```cmake
link_directories(${CMAKE_SOURCE_DIR}/lib/zoom_video_sdk)
target_link_libraries(${PROJECT_NAME} videosdk)
```

Header include errors arise when the compiler cannot locate a header file. For `helpers/zoom_video_sdk_*.h: No such file`, the page says to include both of the paths below, and it notes that the second one serves the `helpers/` relative includes:

```cmake
include_directories(
    ${CMAKE_SOURCE_DIR}/include
    ${CMAKE_SOURCE_DIR}/include/zoom_video_sdk  # For helpers/ relative includes
)
```

One entry calls for a change to application code instead of to packages or build settings. The error "pure virtual method called", which the page files under compiler errors, is attributed to missing implementations of `IZoomVideoSDKDelegate` methods. The prescribed fix is to implement all of the delegate methods, and empty stubs (methods with nothing in the body) are acceptable.